**Q: What information does the sample Zoom bot need to get into a meeting, and what does it do if something is missing?**

In the Zoom plugin's Linux Meeting SDK bot example (anthropics/knowledge-work-plugins), `joinMeetingWithRetry` takes four arguments: the meeting number, the meeting password, the OBF token that lets the bot join "on behalf of" a user, and a display name for the bot. The meeting info and the token come from the REST API.

```cpp
if (meetingInfo.empty() || obfToken.empty()) {
    cerr << "ABORT: Failed to get meeting info or OBF token" << endl;
    return 1;
}

MeetingBot bot(config);
bool joined = bot.joinMeetingWithRetry(
    meetingInfo.number,
    meetingInfo.password,
    obfToken,
    "Transcription Bot"
);
```

The program aborts with exit code 1 in two cases. One is an empty meeting info or OBF token, as shown above. The other is a failed join, which prints "ABORT: Failed to join meeting".